On Monday morning, Rosa finds that the link between her support team's AI agent and a remote server has stopped working. Some lookups that were approved weeks ago now fail, and she cannot tell whether the cause is a permission, a slow response or too many requests.

The skill built for this is mcp-error-and-rate-limit-triage, part of the MCP Connections - Automations.app plugin that Automations.app lists in the Claude marketplace. It diagnoses failed MCP connections and approved reads.

Its diagnosis uses sanitized HTTP/JSON-RPC evidence, meaning request and response records that have been cleaned first. It also draws on the protocol version, scopes, timeout and quota, which cover Rosa's three suspects: scopes for permissions, timeout for slow responses and quota for request volume. The last element is bounded retry design, in which repeated attempts have a limit.